A tutoring company asks Arjun for a Windows panel that lists every study group in the current call so a supervising tutor can enter one and step back out. He needs each room's name for display and its identifier for joining. The Zoom plugin's breakout rooms reference shows both on the Zoom Windows Meeting SDK's `IMeetingBreakoutRoomsController`. `GetBreakoutRoomsInfoList()` returns an `IList<IBreakoutRoomsInfo*>`, and each item provides `GetBreakoutRoomName()` and `GetBID()`, the room's ID. Passing a room ID to `JoinBreakoutRoom` enters that breakout room, while `LeaveBreakoutRoom()` takes no argument and leaves it. Here `pController` is the controller from `pMeetingService->GetBreakoutRoomsController(nullptr)`.

```cpp
IList<IBreakoutRoomsInfo*>* pRoomList = pController->GetBreakoutRoomsInfoList();
for (int i = 0; i < pRoomList->GetItemCount(); ++i) {
    IBreakoutRoomsInfo* pRoom = pRoomList->GetItem(i);
    wprintf(L"Room: %s (ID: %s)\n", 
            pRoom->GetBreakoutRoomName(), 
            pRoom->GetBID());
}

pController->JoinBreakoutRoom(L"room-id");
pController->LeaveBreakoutRoom();
```